Knowing that Claude runs on Google Cloud is not enough to pick a token counting URL, because two offerings exist and the beta Token Count API is reached differently on each. The host name and the end of the path tell them apart. A URL on `claude.googleapis.com` that finishes with `workspaces/$ANTHROPIC_GOOGLE_CLOUD_WORKSPACE_ID/invoke/v1/messages/count_tokens` belongs to the Anthropic managed offering. A URL on `aiplatform.googleapis.com` that finishes with `publishers/anthropic/models/count-tokens:rawPredict` belongs to the Google managed offering.